The example `to_json` prompt in the Claude Academy course "Claude with Amazon Bedrock" asks Claude to extract key data from an article and pass it to `to_json`, a generic tool that accepts any object structure. It opens with the instruction, inserts the article as `{result["text"]}` inside `<article_text>` tags, and closes with the desired structure, one field per line:

```
Analyze the article below and extract key data. Then call the to_json tool.

<article_text>
{result["text"]}
</article_text>

When you call to_json, pass in the following structure:
{{
    "title": str # title of the article,
    "author": str # author of the article,
    "topics": List[str] # List of topics mentioned in the article
}}
```